**The default workspace looks like the easiest place to test CMEK in our Legacy ZDR organization, since it already exists. Good idea?**

Think twice before picking it. When you attach a customer-managed encryption key (CMEK) to a Claude Platform workspace, you can't turn data retention off there afterward. On the default workspace, that holds even for requests from people who didn't choose a workspace.

An organization on legacy zero data retention (Legacy ZDR) uses CMEK in a workspace that it switches to Standard data retention (30 days), and its other workspaces keep Legacy ZDR. Running the test in a workspace other than the default one leaves the default workspace on Legacy ZDR.